Lunch hour is the busy stretch for a food-truck ordering assistant built on Claude, and its developer wants to see in dollars what noon to 2 p.m. cost today. The legacy Usage and Cost API cannot slice money that finely.

Its cost endpoint, `/v1/organizations/cost_report`, groups spending into time buckets (fixed intervals) of one size only, `1d`. Days follow UTC, and a day shows up only after it has ended, so today is not in the report at all. Even the most recent day returned can still be incomplete, which makes it worth fetching again later before treating it as final.

For the lunch pattern itself, `/v1/organizations/usage_report/messages` offers token counts with `bucket_width=1h` or `1m`. Both endpoints need Admin API credentials and are supported for Claude Console organizations. New integrations should use the Usage and Cost Analytics API (beta).